**Do I need to ping a code execution container every few minutes to keep it alive? And would regular use stretch its lifetime?**

Neither. After about 5 minutes of inactivity, a container from Claude's code execution tool is checkpointed. Sending a request with its ID restores it, as long as the request falls inside the 30-day window. That window is counted from creation: containers expire 30 days after they were created, not 30 days after last use.

Don't read the deadline from `expires_at` in the response's `container` object. That timestamp is a shorter rolling value and doesn't report the 30-day limit. To know when a container will expire, record when it was created and add 30 days.